A data scientist has a long Claude Code cloud session cleaning up a forecasting pipeline. He wants to try a riskier approach on a copy of the conversation while leaving the original alone, so he points his terminal command at the cloud session and adds the `--fork-session` flag along with a new message. The reply is:

```
--fork-session can't fork a cloud session, so nothing was opened or sent
```

Claude Code's `--fork-session` flag cannot fork a cloud session. The second half of the error matters for what he does next: no session was opened, and his message was never delivered, so he should not wait for an answer to it. To reach the cloud session, he has to run the command without `--fork-session` and supply the message again, accepting that this flag will not make him a copy.